When a Messages API response opens immediately with the answer or the first tool call and holds no reasoning blocks, it shows the behavior of a request sent with thinking off. A developer tuning such a request still has effort to adjust, because effort continues to govern both text and tool calls. This immediate start, offered on Claude Haiku 5.5, Claude Sonnet 5.5 and other select models, is the result of turning off thinking.